**System prompt recording in Claude Agent SDK sessions**

System prompt recording is the default behavior in which Claude Code saves the system prompt on a session's first request and reuses that record until the session is compacted. As a result, returning to a Claude Agent SDK session with `resume` or `continue` while passing a different `append` (text added after the `claude_code` preset) or a different custom prompt doesn't show Claude the new text on the next turn. It takes effect after that compaction, or in a new session. Recording an `append` or custom prompt by default requires Claude Code v2.1.265 or later.